**I was told effort is an agent-level thing that sessions can't touch. So how do I override the model for a Claude Managed Agents session and still get my effort and geography settings?**

Sessions can set effort. Both `effort` and `inference_geo`, the geography pin, are applied when they appear inside a per-session `model` override. Because the override replaces the agent's whole `model` object, the way to keep those values is to repeat them. For an agent with high effort and a `"us"` pin, the override's `model` object would be:

```json
{"id": "claude-opus-5-6", "effort": "high", "inference_geo": "us"}
```

Drop `effort` and the session uses the model's default level. Drop `inference_geo` and the pin is cleared for that session. An effort level that the model doesn't support returns a 400 error.